**Q: Returning tool output to the Claude API: is there a special "tool" role for that message?**

Use the `user` role. The output goes in a `tool_result` content block inside a `user` message:

```json
{
  "role": "user",
  "content": [
    {
      "type": "tool_result",
      "tool_use_id": "toolu_01A09q90qw90lq917835lq9",
      "content": "15 degrees"
    }
  ]
}
```

Set `tool_use_id` to the `id` of the `tool_use` block being answered, which is the block where the response requested the call. The `content` field carries what your tool produced, `"15 degrees"` in this case. Place this message after an `assistant` message containing the previous response's `content`, unchanged. When that response held several `tool_use` blocks, the `user` message includes one `tool_result` for each of them.